**Telling which actions came from Claude**

A messaging administrator has two questions before staff let Claude write to Outlook, SharePoint and Teams. Can he tell Claude's output from what a person did by hand, and does anything restrain a runaway burst of sends?

The write tools in Claude's Microsoft 365 connector include built-in safeguards for both, with a gap in the first. Emails that Claude sends include an attribution header identifying them as agent-initiated, so mail carries a marker. File writes, calendar writes and Teams messages aren't currently tagged, so he can't rely on such a marker for an uploaded document, a booked meeting or a channel post.

For volume, rate limits apply to writes, sends and recipients. These limits are per user.